**Requirements of the Claude Cookbook agentic search benchmark harness**

The Messages API harness from the June 25, 2026 Claude Cookbook notebook on agentic search has three tool prerequisites. It runs on Python 3.11+. It needs the `anthropic` Python SDK at version 0.111.0 or later. It also needs an Anthropic API key with access to three server tools: `web_search`, `web_fetch`, and `code_execution`. The notebook installs the SDK together with its other packages in one cell:

```python
%pip install -U "anthropic>=0.111.0" pandas python-dotenv
```